# Decision Guide: Choosing a Claude Cookbooks Capabilities Guide

The `capabilities` directory of Anthropic's claude-cookbooks repository offers seven guides. The task at hand determines which one to open.

**You need to sort items into categories.** Choose "Classification with Claude." It is aimed especially at scenarios where business rules are complex and training data is limited. Its steps are data preparation, prompt engineering with retrieval-augmented generation (RAG), testing, and evaluation.

**You have questions in natural language and need database queries.** Choose "Text-to-SQL with Claude," which generates complex SQL queries using prompting techniques, self-improvement, and RAG. It also shows how to evaluate and improve the accuracy of those queries, with evals for syntax, data correctness, row count, and more.

**You have unstructured text and want a graph of entities and their relations.** Choose "Knowledge Graph Construction with Claude." It runs end-to-end through named entity recognition, relation extraction, entity resolution, and multi-hop querying. Extraction is schema-validated through structured outputs, and deduplication is driven by Claude in place of string-similarity heuristics.

**You have a written content policy that a program must enforce.** Choose "Content Policy Enforcement with Claude." In this guide Claude compiles the policy prose into validated JSON rules and extracts typed fields from text and images, while a deterministic rule engine issues the verdict with a full audit trail. Ad creatives, marketplace listings, and community content are covered.

**None of these fits.** The three remaining guides are "Retrieval Augmented Generation with Claude," "Retrieval Augmented Generation with Contextual Embeddings," and "Summarization with Claude."